**Two endpoints, two slightly different timestamps**

Olu wrote a consistency test that lists sessions, fetches one individually and compares their last-activity times. It fails now and then, always on sessions that someone is using at that moment.

The Claude Compliance API behaves this way by definition. On the list endpoint, `GET /v1/compliance/apps/sessions/local`, the `updated_at` field (the last retained inference call) is a lower bound. For a session still active at a page boundary, or at the upper end of a `created_at` filter window, it can momentarily lag the session's true last activity.

When Olu needs the exact latest retained call, he should retrieve the session or its messages. The exception is a session whose `truncated` field is true, meaning it has more than 100,000 inference calls. For such a session `updated_at` is only a lower bound and can differ between the list and retrieve endpoints.